**We enrolled our parent organization in Centralized Management, but none of our organizations use Claude Enterprise. Is enrollment enough for a single admin key across all of them?**

Enrollment satisfies one of two conditions. To create a key that works across every organization under a parent organization, the parent must be enrolled in Centralized Management and must also include a Claude Enterprise organization. Since yours has none, create a key in each organization instead. Once both conditions hold, you create these cross-organization keys, and delete them, on admin.claude.com: open https://admin.claude.com/api-keys, the API keys page under **Identity and access**.